A home renovation planner answers in two or three sentences, so its Go backend sets `MaxTokens` low. Projects stretch over hundreds of messages, and the app relies on having older discussion condensed. Since the move to Claude Opus 5.6, some condensed recaps stop partway through and others never appear.

The condensing feature is compaction, which is in beta and produces a summary of the conversation. Claude Opus 5.6 writes longer compaction summaries than Claude Opus 5.5. With a low `max_tokens`, a summary can be cut off or missing, so a limit that was adequate on the older model may now be too tight.

The developer should raise the limit to leave room for the summary. The parameter is `max_tokens` in the API, `MaxTokens` in the Go and C# SDKs, and `maxTokens` in Java and PHP.